# Tutorial: turning a marketplace report into an exit code

The goal is a Python script that exits non-zero when a zipped plugin marketplace has content problems. It uses the Plugins API, which is limited to Claude Enterprise organizations and needs an Enterprise Admin API key.

```python
import sys
import anthropic

client = anthropic.Anthropic()

with open("marketplace.zip", "rb") as archive:
    report = client.organization.plugin_marketplaces.validate_archive(archive=archive)

print(f"plugins declared: {report.total_plugin_count}")
sys.exit(0 if report.valid else 1)
```

**The upload.** `validate_archive` receives `multipart/form-data` containing exactly one part, `archive`, as a file part with a file name, and accepts no other form field.

**The last line.** The exit code follows `report.valid` because the request succeeds even for bad content. An archive that cannot be read at all still returns a report, with `valid: false`. `total_plugin_count` is the number of plugins declared in `marketplace.json` and is `0` when that file could not be read.

**Explaining a failure.** The report, of type `plugin_marketplace_validation_report`, is identical for `validate_repository` and carries `valid`, `ref`, `commit_sha`, `total_plugin_count`, `manifest_error`, `manifest_error_code`, `plugin_errors` and `plugin_warnings`. Look at the two manifest fields first: they are set when nothing could be validated, because the content was unreadable or `marketplace.json` was missing, malformed or over a limit. Then read `plugin_errors`, where each `{name, error, error_code}` is a plugin a synchronization would skip. One entry, such as `marketplace_sync_bin_directory_not_allowed` for a top-level `bin/` directory, is enough for exit code 1. A warning such as `marketplace_sync_plugin_unrecognized_keys` alone leaves the exit code at 0.

**Timing.** Configure the client timeout well above 120 seconds, the longest a validation runs. An unfinished one reports `marketplace_validate_deadline_exceeded` in `manifest_error_code`. The two validation endpoints together allow an organization 10 validations a minute, each also counted as a read.